**Q: First time touching the Zoom Video SDK on Windows. What do I have to fill in to initialize it, and how do I get logs?**

You fill in a `ZoomVideoSDKInitParams` structure and pass it to `initialize`, which is called once. The Windows API reference in the partner-built Zoom plugin (Anthropic's knowledge-work-plugins repository) marks one field as required: `domain`, a `const zchar_t*` set to `L"https://zoom.us"`. Two further fields deal with logs. The boolean `enableLog` enables logging, and `logFilePrefix`, another `const zchar_t*`, sets the prefix for log files.

```cpp
IZoomVideoSDK* sdk = CreateZoomVideoSDKObj();
ZoomVideoSDKInitParams params;
params.domain = L"https://zoom.us";
params.enableLog = true;
params.logFilePrefix = L"myapp";
sdk->initialize(params);
```